Priya is moving a recipe site's editorial style notes out of a spreadsheet that has columns for title, folder, filename and text. She wants to know how those columns map onto a request that saves each row in a memory store on Amazon Bedrock.

The Claude API's beta Create a Memory endpoint on Amazon Bedrock, `POST /anthropic/v1/memory_stores/{memory_store_id}/memories`, takes two body parameters. `content` is a string or null and carries the UTF-8 text of the new memory. `path` is a string giving the memory's location in the store. A memory is a text document at a path, so Priya joins folder and filename into `path` and puts the title and text into `content`:

```json
{
  "content": "Measurements\nUse grams for dry ingredients.",
  "path": "/style/measurements.md"
}
```

The text can be up to 100 kB (102,400 bytes), and the path must start with `/`.